**Q: I've built on the Claude Platform for a while. If I move to Claude Opus 5.6 or Claude Sonnet 5.6, structured outputs will still be guaranteed to fit my schema, right?**

No. Anthropic's announcement says that on both Claude Opus 5.6 and Claude Sonnet 5.6, structured outputs no longer guarantee a schema match. Structured outputs are responses meant to follow a schema, a defined shape for the data, and code using `claude-opus-5-6` or `claude-sonnet-5-6` cannot count on that match. A second change on the Claude Platform applies to both models as well: thinking summaries, the summaries of the model's thinking, no longer stream. Choosing one 5.6 model over the other avoids neither change.